**Q: We're seeing our self-hosted Agent Proxy contact Anthropic for things that don't look like Claude Code session requests. Is that expected?**

Yes. Besides handling sessions' traffic, the proxy makes calls of its own to Anthropic for three purposes:

- Tokens, which it requests with its key. The Agent Proxy key identifies the proxy to Anthropic.
- Heartbeats.
- The certificate authority (CA) certificate for the GitHub relay, the route that relays GitHub traffic through Anthropic in sessions that use Anthropic-managed git.

Claude Code's download of the proxy travels on the same path to Anthropic. These calls are separate from checks, which describe sessions' requests, and from sessions' API calls such as model calls.